Opus, Sonnet and Haiku support for the Claude API code execution tool covers these models. Opus: `claude-opus-5-6`, `claude-opus-5-5`, `claude-opus-5`, `claude-opus-4-8`, `claude-opus-4-7`, `claude-opus-4-6` and `claude-opus-4-5-20251101`. Sonnet: `claude-sonnet-5-6`, `claude-sonnet-5-5`, `claude-sonnet-5` and `claude-sonnet-4-6`. Haiku: `claude-haiku-5-5` and `claude-haiku-4-5-20251001`. All of them accept the three current tool versions, though on Claude Haiku 4.5 the two newer versions behave like `code_execution_20250825`.